Priya is writing an MCP client for a warehouse tool whose arguments include a shelf number and an "urgent" flag, and she has to copy some of them into HTTP headers. Her first draft prints the flag as `True` and the number however her language formats it.

The Streamable HTTP transport of the Model Context Protocol (MCP), version 2026-07-28, defines the conversion. A server marks a tool parameter with `x-mcp-header`, and the client mirrors its value into an `Mcp-Param-{Name}` header. Clients MUST encode these values first, for safe transmission and to prevent injection attacks. Encoding starts with type conversion:

- A `string` is used unchanged.
- An `integer` is written as a decimal string, such as `42` or `-7`.
- A `boolean` is written in lowercase, as `"true"` or `"false"`.

Priya changes `True` to `true` and writes shelf 42 as `42`.